**I've heard the Claude for Manufacturing skills are told not to line up events from two systems if they can't confirm the clocks match. Is that right, even when a likely link would speed up a root-cause hunt?**

That's correct. Anthropic's Claude for Manufacturing plugin has a shared file, `absent-is-not-zero.md`, that instructs its skills to refuse to correlate across data sources whose time alignment cannot be established. The file gives its reason directly: a spurious correlation presented confidently is worse than no correlation, because it closes an investigation. If a skill tied a breakdown in one system to an event in another without knowing whether the two timestamps share a time basis, people might accept the link and stop looking for the real cause.